A developer of a code-review bot adjusts a thinking setting between a cut-off response and the call that continues it. The setting is one that may change, yet the call comes back with `resumption_request_changed`.

The bot uses Resumable Messages, a beta of the Claude Messages API enabled with `resumption-2026-10-08`, where a resuming request sends a resumption token to continue a stopped turn. The `thinking.block_binding` setting is among the fields that a resuming request can change, with a condition. Changing a field like this one can alter the blocks that Claude sees. When it does, and the token came from a stop at `max_tokens` or at the server timeout, the request returns `resumption_request_changed`.

Here the review had stopped at `max_tokens`. The developer avoids this cause of the error by keeping `thinking.block_binding` at its original value when resuming from either kind of stop.